Consider an agent asked to change code in a repository and then deal with a pull request for it. In Claude Managed Agents, the repository reaches the agent by being mounted in the sandbox of the session, while the pull request work goes through the GitHub MCP server. Both capabilities are grouped under one feature name, GitHub access.